Catching a gross arithmetic mistake in a law student's deadline calculation is a different job from calculating the deadline, and Anthropic's legal-clinic plugin does only the first. The student works out the due date and enters it. When that date lands outside the rough range that the plugin holds for the deadline type, it gets flagged so that it can be re-checked. The flow that raises this flag is `/legal-clinic:deadlines --add`.